Sofia's language-practice app sends its summary request with a special "You are a summarizer" system prompt, so that request begins differently from her normal chat calls. She wants it to reuse the cached conversation.

Prompt caching needs an identical message prefix structure between requests. The `compact()` method in the traditional compaction example of the Claude Cookbook's "Session memory compaction" recipe (Anthropic Python SDK, `MODEL = "claude-sonnet-4-6"`) keeps the main chat's system prompt for cache sharing:

```python
response = client.messages.create(
    model=MODEL,
    max_tokens=5000,
    system=self.system_message,
    messages=add_cache_control(self.messages)
    + [{"role": "user", "content": SESSION_MEMORY_PROMPT}],
)
```

`add_cache_control` is the recipe's helper: it converts messages to list format and sets `"cache_control": {"type": "ephemeral"}` on the last user message. `SESSION_MEMORY_PROMPT` holds the summarization instructions. Sofia should move her summarizer instructions out of `system` and into that final user message.